**What to do with a subpoena or warrant when asking Anthropic for records**

An investigator who holds a warrant or subpoena related to the records being sought should attach it to the email sent to Anthropic. Other documents that bear on the matter should be attached as well, since those two are only examples. Anthropic refers to these attachments as relevant documentation, one of the items it asks for in law enforcement requests from agents authorized to gather evidence for an official investigation.